On a game studio's engine team, a programmer is frustrated by the size of the repository. Some source files run very long, and he only needs Claude to look at a few functions and the places that call them, the way his own editor lets him jump straight to a definition.

The Serena plugin is meant for this. According to its listing in the Claude plugin marketplace, Serena turns Claude into a coding agent with IDE-like capabilities, that is, abilities similar to those of an integrated development environment. It is an MCP server that supplies semantic code retrieval and editing tools operating at the symbol level, on named elements such as classes, functions and methods. Because the tools address symbols, Claude can navigate a large codebase without reading entire files.